Should `api.anthropic.com` be exempted from TLS interception along with the relay hostnames in a Claude Enterprise MCP tunnel deployment? Not if your organization enforces network-level access control with Tenant Restrictions. In that case the forward proxy keeps intercepting that hostname, regardless of whether the tunnel client is exempt or all connections are inspected, and the tunnel's owning organization goes on the Tenant Restrictions list.